**Before keeping a configuration because it timed faster**

A single pass that shows lower latency is not yet grounds to adopt a change to a Claude API app. Run the candidate and the baseline interleaved, and complete three full passes of each. Measure from the same client over the same path throughout. If the timings still do not separate the two, say "can't tell" instead of naming a winner. Together these requirements are the noise rules that latency deltas in an eval hill-climb have to clear.